On the first day of building an agent for warranty claims, a developer asks what to work from and what the earliest version should contain.

Step 06 of Anthropic's forward deployed engineering (FDE) playbook, published December 7, 2026 as "How Anthropic's engineers turn ideas into AI agents," is the "day zero" prototype. The first agent spec is based on two documents: the standard operating procedure (SOP) and the Agent Requirement Document (ARD), which discovery produces and which resembles a product requirement document.

The prototype brings together four building blocks: the system prompt, the skills that capture how the work is done, the tools the agent uses to reach company systems, and the knowledge it draws on. The team will refine these same pieces during hillclimbing, when the agent is improved against its evals.